An engineering manager, Aiko, has two questions about her team's automated security reviews. If an old password is buried in the code, could the review repeat it? And does a review with no findings mean the change is safe?

For the Claude Security GitHub Action, the first answer is yes. Four outputs can show a credential from the scanned code: a review, a job summary, a code scanning upload, and a report handed to a second job. Masking of credentials is a model's best effort, so it can miss one.

The second answer is no. A clean review is not proof that vulnerabilities are absent. Aiko should regard all four outputs as places where a credential might appear, and should not present a clean review to her team as evidence that the change has no flaws.